Anthropic's physics set (70 internal research-level problems) and HLE (Humanity's Last Exam) gave these results for a single Claude Opus 5.5 agent:

| Comparison | HLE | Physics |
| --- | --- | --- |
| `low` score vs. `medium` | 3.4 lower | 14.0 lower |
| `low` typical time vs. `medium` | 30% less | 47% less |
| `medium` with sentence and clock vs. `low` | 2.5 higher | 11.0 higher |

The sentence says time matters, and the clock shows elapsed seconds. Across these two sets and the DRACO benchmark, that setup's typical task lasted 1.2 to 3.2 times as long as at `low`.